**The itinovo CRM plugin for Claude only handles quotes, right? Nothing for operations or the back office?**

No, its Claude marketplace listing goes beyond quoting. It says that users of itinovo, the CRM for travel agencies, tour operators and DMCs, can review the week's departures and prepare their documents by talking to Claude. They can also review the agency's numbers, record a client's emails on the booking, and enter a period's invoices and payments into the accounting software. These tasks sit alongside the sales work that the listing names, such as drafting quotes from client requests and following up the ones that await an answer.